**Q: I've built single agents for a while. When several agents share a goal, how are they usually organized, and how do they talk to each other?**

Anthropic's guide to building effective AI agents names two possible arrangements in its architecture overview: orchestrators that delegate to specialist agents, or hierarchical structures in which senior agents manage subagents. For communication, agents either exchange information directly or go through shared memory and message queues that coordinate their efforts. The guide also notes that Agent Skills, modular packages of specialized knowledge, workflows and tool integrations, can be strategically distributed across the agents to create deep specialization. In every case, multiple agents with specialized capabilities work toward common goals.